A Claude Tag bundle's credentials and domains can be edited with an `update` call in the Anthropic Python SDK, but its targets cannot. Targets can be added, read one at a time, listed and removed. Those four operations are the `create`, `retrieve`, `list` and `delete` methods of the beta resource `client.beta.organization.claude_tag.bundles.targets`, which lacks the `update` method found on `bundles.credentials` and `bundles.domains`.

```python
# client: SDK client; params: request parameters
bundles = client.beta.organization.claude_tag.bundles
bundles.credentials.update(credential_id, bundle_id=bundle_id, **params)
bundles.domains.update(domain_id, bundle_id=bundle_id, **params)
# bundles.targets has no update method
```